**Changing an auto receptionist's policy and subsettings**

When a developer needs to add, update or delete a policy subsetting on a Zoom Phone auto receptionist, the path is `/phone/auto_receptionists/{autoReceptionistId}/policies/{policyType}`, with POST (`AddPolicy`), PATCH (`updatePolicy`) or DELETE (`DeletePolicy`). Reading or updating the policy itself uses `/phone/auto_receptionists/{autoReceptionistId}/policies`, where the Zoom Phone API names the GET operation `getAutoReceptionistsPolicy` and the PATCH operation `updateAutoReceptionistPolicy`.